A restaurant ordering kiosk needs Claude Sonnet 5.5 to begin replying without reasoning first. The developer's instinct is to switch reasoning off with `thinking: {"type": "disabled"}` in the Messages API request.

For Claude Sonnet 5.5, the correct value is `thinking: {"type": "between_tools"}`, not `"disabled"`. It makes the model respond with no up-front thinking. Whether it is accepted depends on effort, the `output_config.effort` setting for how many tokens Claude spends. `between_tools` works at `low`, `medium` and `high`. Combined with `xhigh` or `max`, it returns a 400 error, and those levels should use adaptive thinking, the model's default mode.

```python
client = anthropic.Anthropic()

response = client.messages.create(
    model="claude-sonnet-5-5",
    max_tokens=4096,
    thinking={"type": "between_tools"},
    output_config={"effort": "low"},
    messages=[{"role": "user", "content": "Which soups are vegetarian?"}],
)
```

The example uses the Python SDK.